The Webhooks → REST API chain, as defined in the Zoom plugin's webhooks subscriptions reference, starts with an incoming notification. Its pattern is "Receive event, fetch details": a Zoom webhook event arrives at the endpoint, and the integration then calls the Zoom REST API for more information. The stated use case is downloading a recording on completion. It is one of three skill chains (webhook and API combinations) that the partner-built plugin in Anthropic's `knowledge-work-plugins` repository lists.